**Q: What does "ask-before-running rules with no command-line form" mean? Claude Code showed it when I tried `/tui`.**

Changing renderers restarts Claude Code, and certain permission rules are handed to the new process through the `--allowed-tools` and `--disallowed-tools` flags. Ask rules have no flag of their own.

So when a permission update from a hook or SDK caller has added ask rules alongside the rules passed through those two flags, Claude Code can't reproduce them on the new command line. It shows `Cannot switch renderers in this session` with that reason in parentheses and changes nothing. Make the switch with `/tui fullscreen` or `/tui default` in a session started without those rules.